`sshHostAllowlist` is the Claude Code managed settings key that limits Claude Desktop's SSH sessions to approved hosts, and removing a machine from it can affect sessions already running. Claude Desktop v3.6556.0 or later tries to end the user's sessions on that machine, provided it's still connected there when it reads the new list. Desktop can take half an hour or more to read a change. To stop sessions that keep running, end any processes left on the machine.